An approval screen for Claude Managed Agents does not need a separate request per click, nor a separate reply format per kind of tool. If a reviewer decides on three pending calls together, the client can place all three answers in a single `events` request. Every answer uses the same event type, `user.tool_confirmation`, whether the pending call came in as `agent.tool_use`, `agent.mcp_tool_use` or `agent.custom_tool_use`. Each one points to its call through `tool_use_id`, which holds the triggering event's `sevt_...` ID.